**An email address where the ID belongs**

Testing a lockout button for a car-rental company's admin panel, a developer puts the employee's email address in the URL and gets a 400. She wants to know what else can go wrong before shipping.

The Claude Enterprise Admin API's beta endpoint `POST /v1/organizations/users/{user_id}/sign_out` expects an `id` that starts with `user_`, which `GET /v1/organizations/users` returns. These responses point to setup mistakes:

| Status | Cause |
| --- | --- |
| 400 | The path `id` doesn't start with `user_`, or the `anthropic-beta` value is omitted (the message names it) |
| 400 `organization_not_enrolled_in_beta` | The endpoint isn't available to the organization |
| 403 | The key lacks the `write:members` scope |
| 404 | The organization has no member with that ID |

The header to send is `anthropic-beta: admin-user-sign-out-2026-10-08`; the SDK and the CLI add it automatically. Looking up the ID by email requires the `read:members` scope.